Organization discovery lets people who sign up for Claude with a work email address find and join a Team or Enterprise organization, and it is enabled from Organization settings > Organization and access. The steps require an Admin, Owner or Primary Owner. The organization's domains are listed at the top of the page; click the toggle under Discoverable for the domain users should search for. Then find New member approval under User provisioning and pick "Approve automatically" or "Require admin approval." Single sign-on (SSO) must be off for the feature to be available.